**Kernel-checked provenance for cross-session messages (TypeScript Agent SDK)**

When one of your Claude Code sessions messages another through the cross-session messaging socket, the kernel can confirm which process made the connection, independent of anything in the payload. That check has limits. It points to the forwarder when another process relays a message, and process IDs get reused, so it can't serve as an authentication token. On Windows, or when a message bypassed the socket, no verified ID is available, and the message should count as unverified. The TypeScript Agent SDK reports this process ID, from Claude Code v2.1.216, as `verifiedPeerPid` in the `peer` origin.